**Q: I thought the RainFocus connector was more than a lookup tool and could also change records from Claude. Is that so, and which ones?**

That's right. The RainFocus connector's listing in the Claude marketplace names several write capabilities. Claude can update exhibitor and booth records, staff assignments included. It can create and manage meetings and add participants to them. It can also create and update accounts and manage registration codes. On the meeting side, it can check availability for meeting programs as well. One condition applies to all of the writes: a RainFocus admin enables write actions individually, tool by tool, so what Claude can change in your event depends on what that admin has turned on.